**Where does Claude Code get the spend percentage?**

*Is the cap percentage in Claude Code computed locally? I worry that it could differ from the number our Claude apps gateway blocks on.*

It comes from the gateway. The Claude apps gateway adds `anthropic-ratelimit-unified-*` headers to each successful `/v1/messages` response for a developer who has a cap, and Claude Code takes both the percentage and the 75% and 95% usage warnings from those headers. The spend a developer sees is the gateway's own estimate, the same figure it uses to enforce the cap.

It remains a USD estimate, so reconcile against your provider's usage reporting for billing. The headers are omitted when the spend check can't reach Postgres and the gateway fails open.